A trustee at a mid-sized college is preparing for a board meeting and wants to know whether any university has given an AI model to its whole community rather than to a few departments. She also wants to know who would lead such an effort.

Syracuse University is one example. Anthropic's Claude Enterprise customer Q&A, "Why Syracuse University gave Claude to 30,000 students, faculty, and staff," describes a rollout of Claude to every student, faculty member and staff member at the university. The total is 30,000 people. Jeff Rubin, Syracuse's Senior Vice President and Chief Digital Officer, led the rollout over the two years before the interview. For the trustee, the case gives a scope, which is everyone on campus, and an owner, a senior executive whose title covers digital operations.